**Deleting a line did not stop the background runs**

A developer wants a Claude Managed Agents (beta) coordinator to quit launching phased multi-agent runs, so they define the agent without the enabling line in its `multiagent_20261001` block. The agent can still start runs. On that type the feature defaults to on, and an omitted member simply falls back to the default. The fix is to state the opposite value, shown here as a Python SDK argument:

```python
multiagent={
    "type": "multiagent_20261001",
    "workflows": {"type": "disabled"},
}
```

That `workflows` member is the off switch for dynamic workflows.